**Q: Our completion history in Claude Academy's Org report shrank after a few people left the company. Are those records lost?**

Not necessarily. Org reports list current members only, so a person's rows vanish from the report when they leave your organization, and their earlier completions and badges go with them. Those rows come back if the person rejoins using the same Claude account. Deletion is different and can't be undone: when a learner deletes their Academy data, or deletes their Claude account, their rows are removed permanently. So for someone who has only left, the rows can still return, while for someone who deleted their data or account they can't.